A sales representative named Tomás has to visit a client in another city next month and has about ten minutes between calls to settle on travel. He knows his destination and his dates, and he mostly wants to see the low-priced choices and the good ones without a long search.

The eDreams plugin in the Claude marketplace describes this kind of exchange. Its listing says: "Just tell it where and when you want to travel, and it quickly shows the cheapest and best options so you can decide faster." The input it asks for is the place and the timing of the trip. Tomás would state the city and the dates in conversation, and eDreams, by its listing's account, would then present the cheapest and best options for him to pick from. The speed and the quality of those options are eDreams' own claims about its plugin.